`Extra inputs are not permitted` is an HTTP 400 error that Claude Code displays when the endpoint receiving a request refuses one of the request's fields as an input it doesn't accept. The endpoint's message identifies the field just before the phrase:

```text
API Error: 400 ... context_management: Extra inputs are not permitted
```

Here the rejected field is `context_management`, a beta-only field that Claude Code sends. The named field guides the fix, as `context_management`, `defer_loading` and `diagnostics` each have version-specific advice.